Elif keeps the compatibility spreadsheet for her team's Model Context Protocol (MCP) gateway. It has one version column, filled with `2026-07-28`, and she assumes that date also identifies every add-on authorization mechanism the gateway uses.

That assumption can fail. The add-ons are MCP authorization extensions, optional mechanisms defined in addition to the core protocol. The MCP authorization specification (version 2026-07-28) describes them as versioned independently: extensions follow the core MCP versioning cycle but may adopt independent versioning as needed. An extension's version can therefore line up with the core cycle or diverge from it, and the core protocol version alone does not reliably tell Elif which version of an extension is in use.

She adds a separate version column for each adopted extension, taking the extension names from the supported list in the MCP Authorization Extensions repository at https://github.com/modelcontextprotocol/ext-auth.